A landlord-tenant lawyer working alone juggles short eviction cases and a few disputes that drag on for years, and he wants his tools to plan deadlines accordingly. The solo path of the `/cold-start-interview` skill, part of the litigation-legal plugin in Anthropic's claude-for-legal repository, opens with Section S1, Practice shape and caseload. It asks five things. Caseload size covers how many active matters he carries and how many is too many. Matter mix is rough percentages of plaintiff versus defense and practice areas, where a sentence is enough. Jurisdictions means his states and courts, federal included if relevant. Typical case duration, in weeks, months or years, helps downstream skills scale effort and deadline horizons. Capacity flags ask when he stops accepting cases and how he knows he is over capacity.